A hotel group has one parent Claude organization and a linked organization for each brand. Its nightly job must read every brand's security control results, but the only credential on hand is a key issued for the boutique brand alone.

That key cannot do the whole job. The Security posture endpoint of the Compliance API, `/v1/compliance/organizations/{organization_id}/security_posture`, requires a Compliance Access Key that meets two conditions. It has to cover the organization named in the path, and it has to hold either the `read:compliance_org_data` scope or the `read:org_audit` scope.

Coverage depends on the kind of key. A key for a single organization can name only that organization, so the boutique key reads only the boutique brand. A key for the parent organization can name any linked organization, which is what the nightly job needs. The job still makes one call per brand.